**Finding a Zoho Books organisation's country, currency and fiscal year start**

A month-end close may need to know which country a business is in, which currency it uses and when its financial year begins. For a ledger kept in Zoho Books, one connector call supplies all three, as the fields `country_code`, `currency_code` and `fiscal_year_start_month`. That call is `get_organization`, as documented in `zoho-books-reconcile.md`, the Zoho Books reference for the month-end-prep skill in Anthropic's small-business plugin.